For a mobile game's localisation helper, the rule fits in one sentence: let the server judge everything, but ask a person before shell commands and stay off the web. The developer wants a configuration about as short.

The `agent_toolset_20260401` of Claude Managed Agents has two layers for this. `default_config`, shaped `{"enabled": bool, "permission_policy": {...}}`, applies to all the built-in tools. The `configs` array then overrides it for individual tools, each identified by `name`:

```json
{
  "type": "agent_toolset_20260401",
  "default_config": { "enabled": true, "permission_policy": { "type": "auto" } },
  "configs": [
    { "name": "bash", "permission_policy": { "type": "always_ask" } },
    { "name": "web_fetch", "enabled": false },
    { "name": "web_search", "enabled": false }
  ]
}
```

An override can change the policy, as for `bash`, or switch a tool off, as for `web_search`. Both `default_config` and `configs` are optional; `type` is the only required field of the toolset.